Minor groups of failures can be passed over indefinitely while a Claude-powered app is tuned against an eval. Each costs one or two cases, and the per-round analyzer in eval hill-climbing always goes after whichever one behavior loses the grade most often. Sorting the leftover failures by root cause reveals what that selection rule hides. The collection of many small buckets exposed this way is known as the long tail.